A staff lawyer at a legal aid office has no general counsel and no partners. She answers to a supervising attorney and a director, and she doubts that a tool for tracking regulations can describe that arrangement.

The Regulatory Counsel plugin in Anthropic's claude-for-legal repository covers it with a practice setting called "Government / legal aid / clinic," offered during `/regulatory-legal:cold-start-interview`. For users who pick it, the interview asks about supervision structure and any restrictions on their practice.

The skill then tells Claude to substitute the supervision chain used in that setting, such as a supervising attorney, director, or oversight committee. Its instruction is "Keep the structure, relabel the roles." The escalation entries in her practice profile keep the same structure, but they name the roles that exist in her office.